**`diagnostics.cache_miss_reason.type`**

`diagnostics.cache_miss_reason.type` is the field through which cache diagnostics on the Claude API reports where a request diverged from the one before it. It points to one of four places: the model, the system prompt, the tools, or the message history. The field is informative on later turns of a conversation, once there is an earlier request to compare with. Cache diagnostics is the opt-in server-side comparison for prompt caching; it requires a platform that has the feature and a `diagnostics` object on every request.